A home goods retailer's developer has to show leadership what a shopping assistant and a back-office assistant could look like, and the real product database isn't connected yet.

Claude for commerce, the open-source blueprint at https://github.com/anthropics/commerce-agents, has runnable vertical examples for this stage. Each one includes a customer storefront and a merchant portal over fictional data, so he has something to demonstrate before integration.

The retail example is the closest match. Its storefront covers search, comparison, plans, cart, checkout, and memory over the built-in components. Its merchant portal has a daily digest, staged restocks and listing fixes, and the analysis delegate over a SQL view. Staged changes wait for a person's approval before they apply. The analysis delegate is an optional part of the merchant agent that runs read-only queries under a time and size budget.

The other three examples cover travel, telecom, and entertainment.